An analyst at a ministry's statistics office knows the health topic she cares about but not the formal name of the measure, and she wants to know whether an AI connector offers more than lists to scroll through. The Demographic and Health Surveys (DHS) MCP on the Claude marketplace does. It lets AI tools query the DHS Program's public aggregate-indicator API, and besides its tools named `list_dhs_*` it provides five others:

```
search_dhs_indicators_by_text
get_dhs_indicator_profile
resolve_dhs_filters
search_dhs_indicator_data
get_dhs_data_availability
```

Two of these names begin with `search_`, two with `get_`, and one with `resolve_`. The name that matches her problem is `search_dhs_indicators_by_text`, and `search_dhs_indicator_data` and `get_dhs_data_availability` are the two whose names refer to data. Together with the nine listing tools, these five bring the MCP's total to 14.